The Anthropic SDK for PHP, published on Packagist as `anthropic-ai/sdk`, is licensed under the Apache License, Version 2.0. The project previously used the MIT License, and two exceptions follow from that change. Versions of the SDK released before the switch remain under the MIT License. Third-party contributions that were merged before the switch also remain under the MIT License.